**Who stops Claude from opening a `data:` or `chrome:` address?**

Your application does, because the Claude API applies no filter to the URLs Claude opens and can't reject one for you. Schemes such as `javascript:`, `file:`, `data:` and `chrome:` should get an error result, as should anything else that isn't `http` or `https`. Read the scheme with a URL parser instead of matching a string prefix, after treating scheme-less input as `https://`. The history keywords `"back"`, `"forward"` and `"reload"` are valid. This logic lives in the handler for `navigate`, a member of the browser use tool (`browser_toolset_20260801`), which should refuse input like this:

```json
{ "url": "file:///etc/hosts" }
```